**A 400 error after moving a chat app to Amazon Bedrock**

Lena's inventory assistant reused earlier messages without trouble until her team moved it to Amazon Bedrock. Now requests fail with a 400 error.

The cause is the top-level `cache_control` field that turns on automatic caching. Amazon Bedrock (`bedrock-runtime`) returns a 400 error for that field on models without automatic caching there. Prompt caching still works in that case, but Lena has to place the marker, the point where the cached text ends, on the newest message herself on every turn.

The method depends on which Bedrock API she calls:

- With InvokeModel, she adds `cache_control` to the end of the newest message.
- With Converse, she adds a `cachePoint` after the end of the newest message.

Leaving the marker on one fixed message would leave later messages uncached, so it has to move each turn.